Letting Claude both fetch a web page and run a command on your machine takes two tool definitions in one Claude API request. Fetching is a server tool that the API executes. The command runner is a client tool that you define with a name, description and input schema, and execute yourself. With the Python SDK, both entries go into a single `tools` array:

```python
response = client.messages.create(
    model="claude-opus-5-6",
    max_tokens=4096,
    tools=[
        {"type": "web_fetch_20250910", "name": "web_fetch", "max_uses": 5},
        {
            "name": "run_command",
            "description": "Run a shell command on this computer and return its output.",
            "input_schema": {
                "type": "object",
                "properties": {"command": {"type": "string"}},
                "required": ["command"],
            },
        },
    ],
    messages=[{"role": "user", "content": "Summarize https://example.com/article and run uname -a."}],
)
```